**Briefing: where a Zoom Contact Center endpoint's verb and its scope action differ**

Granular OAuth scopes for Zoom Contact Center contain an action word: read, write, update or delete. According to the Zoom plugin's granular scopes reference (in Anthropic's knowledge-work-plugins repository), the action does not always match the verb in the endpoint's name.

**The baseline.** Agent Statuses lines up one to one on the `system_status` resource. Get uses `contact_center:read:system_status:admin`, create uses `contact_center:write:system_status:admin`, update uses `contact_center:update:system_status:admin`, and delete uses `contact_center:delete:system_status:admin`.

**Asset Library updates are writes.** All Asset Library endpoints share the `asset_library` resource, and only three scopes appear for it. Creating, updating or duplicating an asset, and creating or updating an asset category, fall under `contact_center:write:asset_library:admin`. No update scope is listed for this group. Getting and listing assets and categories use `contact_center:read:asset_library:admin`.

**One Asset Library delete is also a write.** Removing an asset or an asset category calls for `contact_center:delete:asset_library:admin`, but the "Delete asset items" endpoint is listed under `contact_center:write:asset_library:admin`.

**Flow verbs are grouped.** Several flow endpoints have verbs that name none of the four actions. Importing a flow and adding flow entry points count as writes (`contact_center:write:flow:admin`). Editing and publishing a flow count as updates (`contact_center:update:flow:admin`). Removing flow entry points shares `contact_center:delete:flow:admin` with deleting a flow.